**Handling `thread_not_found` with a replay**

The code `thread_not_found` arrives with status 404 and tells the client that the Claude API can't continue a message thread, the beta feature that holds a Messages API conversation on the server. It answers a continue request, which carries only the new messages and the previous response `id`. The remedy is called a replay: put the whole conversation, new messages included, into a fresh create request with `system` and `tools`, and set the parameter as follows.

```json
"thread": {"type": "create"}
```